**We run Claude Code through an LLM gateway. Will the default model we chose in the claude.ai admin console apply there?**

It won't. The organization default model, a Claude Enterprise feature for Claude Code v2.1.196 or later, reaches only sessions authenticated with the Anthropic API. For LLM gateway deployments and everywhere else, set the `model` key in managed settings:

```json
{
  "model": "claude-sonnet-5"
}
```

That value chooses the model a session starts on, and it doesn't enforce anything: users can still open `/model` and switch. Don't confuse the organization default with organization model restrictions, which disable models in the same admin console and do reach LLM gateway deployments, except with a gateway credential or company sign-in.